**List Memory Versions with curl on the Claude API**

List Memory Versions, the beta Claude API endpoint that returns a memory store's version history, can be called with a plain curl command. The shell variable `MEMORY_STORE_ID` holds the store's `memstore_...` ID, and `ANTHROPIC_API_KEY` holds the API key, which is sent as a bearer token in the `Authorization` header. Two more headers set the API version and the beta name.

```bash
curl https://api.anthropic.com/v1/memory_stores/$MEMORY_STORE_ID/memory_versions \
    -H 'anthropic-version: 2026-10-21' \
    -H 'anthropic-beta: agent-memory-2026-07-22' \
    -H "Authorization: Bearer $ANTHROPIC_API_KEY"
```